The head of a pharmacology research group has scientists who think in hypotheses and experiments, and she asks whether they could reach specialized scientific models simply by writing out their questions in ordinary language.

The SandboxAQ plugin for Claude is aimed at that need. SandboxAQ builds Large Quantitative Models (LQMs), which its Claude marketplace listing describes as combining physics-based simulation with machine learning. The listing says these LQMs are now accessible through large language models. In SandboxAQ's words, "Researchers can access frontier scientific AI in natural language, moving faster from hypothesis to breakthrough." That speed claim belongs to SandboxAQ's listing. To give her team this route, the group head would go to claude.com/marketplace/plugins/sandboxaq and use the "Add to Claude" link on the SandboxAQ page.